**`allowedTools` (Claude Agent SDK)**

`allowedTools` in TypeScript, written `allowed_tools` in Python, is the Claude Agent SDK option that pre-approves the tools it lists. The pre-approval has an exception for the calls that no allow rule approves. The option works at the permission layer, which decides whether Claude Code approves a call. Leaving a tool off the list does not remove it from Claude's context, and calls to it go through the permission flow.

```typescript
options: {
  allowedTools: ["mcp__weather__get_temperature"]
}
```